Nadia writes the internal help wiki for her team and has collected three reports of one Claude Code failure, each ending in different advice. She isn't sure whether they deserve three entries.

One entry covers them. All begin `API Error: Effort 'xhigh' isn't available with thinking turned off on this model`, meaning extended thinking is off while the effort level is above `high`, a combination the selected model rejects. Only the hint after the `·` varies by session:

- One form reads `run /effort high to continue, or turn thinking back on (unset MAX_THINKING_TOKENS=0)`.
- A non-interactive session reads `use --effort high (or the effortLevel setting)`.
- A session run by the Claude Desktop app reads `you can lower effort to High`.

The remedy is shared: lower effort to `high` or below, or turn thinking back on.